Mid-conversation tool changes let an application alter which tools Claude is offered after a conversation is under way. A tool can be offered or withdrawn, and the tools array in the request stays as it is. Because that array is unchanged, the cached prefix, the prompt content that prompt caching reuses, stays valid. Claude Platform lists the feature under mid-conversation system messages.